Energy Aspects is a plugin listed in the Claude marketplace at claude.com/marketplace/plugins/energy-aspects. Its purpose is to provide access to the energy market research and data of the firm of the same name. Through it, AI agents get direct access to three kinds of material: research reports, real-time analyst commentary, and timeseries data. The coverage spans oil, gas, power, and related markets.